# Where the Claude Tag API stops and claude.ai takes over

An integration built on the Claude Tag API, a beta limited to Claude Enterprise organizations, shares control of Slack channels with people working in claude.ai. Several boundaries shape what code can do alone.

**Ownership.** An organization owner makes the Slack connection. For an Enterprise Grid, a group of workspaces under one company, an active connection extends ownership to all Grid workspaces that another organization hasn't connected. The Grid is not itself a resource of the API and has no ID in it.

**Grid-level settings.** An owner can store settings on the Grid, and channels stored under the Grid's ID inherit them. The API reports their source as a `slack_workspace`, yet Get Slack Workspace answers `404` for that ID, so claude.ai is the place to look.

**Owner-managed channels.** Certain settings that an organization owner manages in claude.ai, a restricted runner pool among them, make an API removal fail with `400` and no `error_code`. An owner must remove the channel in claude.ai. A group direct message produces the same status and should be skipped. Both refusals reach every organization, with Claude on or off.

**Turning Claude off.** Removal normally depends on Claude being off. An organization with a restricted compliance configuration, zero data retention being one example, has no API route to turn it off; its removal request goes through while Claude is on.

**Changes to IDs.** A person who sets a channel up again in claude.ai with read-only mode off can replace its record, giving it a new `slch_` ID. Removing a channel or workspace and setting it up again is the only other way a `slch_` or `slws_` ID changes. The old ID returns `404` in both cases.